# Measuring prompt engineering progress with a number

A developer refining a prompt that asks Claude for code needs a way to tell whether the changes help, and subjective assessment can be replaced with a quantitative measure. The method is to implement code-based grading, run the evaluation, refine the prompt, and see whether the score rises. The first result says nothing good or bad on its own and serves as the number to improve on. That starting result is called the baseline score.